Narrowing a list of groups to those whose names start with certain text is possible on the Claude API's List Compliance Groups endpoint. Someone looking for a group called "Engineering Team", for instance, can filter on the prefix `Engineering`. The prefix goes to `GET /v1/compliance/groups` as a string in the `name_prefix` query parameter, which is optional and defaults to `""`, an empty string.